**"The check didn't pass" in Claude Tag**

"The check didn't pass" is the message that the **Connect a gateway** dialog in Claude Tag's Federated agent access shows when a gateway's connection check fails. The check sends two test requests: the gateway must reject a token whose subject isn't your organization and accept a token for your **Control subject**. Because the console uses this single message for every failure, it doesn't tell you which request went wrong. When the address you entered was new, the failed check left nothing registered.